vcpkg is the dependency manager that the Zoom plugin's Windows Meeting SDK skill uses, in Anthropic's knowledge-work-plugins repository. The skill clones it from Microsoft's GitHub repository into `C:\vcpkg`, bootstraps it, runs the integration command, and then installs two packages for the `x64-windows` target: jsoncpp and curl.

```powershell
# Install vcpkg
git clone https://github.com/Microsoft/vcpkg.git C:\vcpkg
cd C:\vcpkg
.\bootstrap-vcpkg.bat
.\vcpkg integrate install

# Install dependencies
.\vcpkg install jsoncpp:x64-windows
.\vcpkg install curl:x64-windows
```